# Sign in with Claude: what an app learns about a person

Sign in with Claude is a beta feature for developers who want people to use their Claude account as the way into a third-party app. It covers both moments of account access: a new person can sign up for the app with a Claude account, and a returning person can sign in with it.

In this arrangement Claude plays the role of an OpenID Connect provider, the party that tells an app who is signing in. What the app receives is narrow. It gets an ID for the person, and that ID is unique to the app. It can also ask for two pieces of profile information, the person's name and their email address.

Three things stay out of reach: the person's Claude data, their Claude plan, and their billing. An app therefore cannot use the sign-in to find out which plan someone is on. A platform that wants its customers' Claude usage billed to each customer's own organization needs a different option, called linked billing.

An email address that arrives through Sign in with Claude deserves some care. Receiving an address is not the same as knowing that it is verified, and the app should treat it as verified only if Claude marks it that way. The distinction matters most when the address matches an account that the app already has, because deciding how accounts are matched and merged is left to the developer.